**Repeated or missing `SYSTEM_PROMPT_DYNAMIC_BOUNDARY` markers**

`SYSTEM_PROMPT_DYNAMIC_BOUNDARY` divides an array-form `systemPrompt` in the TypeScript Claude Agent SDK into a static block and a per-request block. If it appears more than once, the first occurrence is the split and the SDK removes the others. If it is absent, the SDK joins all the strings into one block, the same as passing one string.

```typescript
// Split after a; b and c share the second block
systemPrompt: [a, SYSTEM_PROMPT_DYNAMIC_BOUNDARY, b, SYSTEM_PROMPT_DYNAMIC_BOUNDARY, c]

// One block
systemPrompt: [a, b, c]
```